After a third tense meeting, a postdoc cannot see why her lab head seems unimpressed. She thinks she has built a useful method, while he keeps asking what it reveals about biology. The referee reports on her last manuscript read much the same way.

The Optimization Function Selection skill in Anthropic's bio-research plugin (repository anthropics/knowledge-work-plugins) describes this pattern. According to the skill, a common source of conflict between trainees and PIs (principal investigators), or between authors and referees, is a misunderstanding about which category a project falls under. It says the root cause is often a failure to articulate evaluation criteria clearly.

The skill's remedy is to say the category aloud, using the sentence "This project should be evaluated as [basic science/technology development/invention]." The postdoc would fill in technology development and then define the axes on which the method should be scored.